Adopting a newer Claude API version from Ruby is a dependency upgrade. Each API request is handled under some API version, and for Ruby callers that version is tied to the SDK: it is whichever one was current when the installed major version came out. A developer who wants the later API version needs the next major release of the Anthropic Ruby SDK, the `anthropic` gem, which follows SemVer (semantic versioning) conventions.